A connection that can't be established gets one more try after a 100ms pause, within the same timeout budget and under the same `webhook-id` and signature. A request that the server did answer gets none, whatever the answer was. This is the complete retry behavior of Inference hooks, the Claude Enterprise-only feature in which Anthropic calls your AI security server over HTTPS for an allow or deny verdict.